# Briefing for Reviewers of a Generated Protocol Draft

**Subject.** A protocol assembled by the clinical-trial-protocol skill, which belongs to the healthcare plugin in Anthropic's anthropics/healthcare repository.

**Status of the document.** The skill's completion summary calls its output "a DRAFT protocol for planning and discussion purposes ONLY." The summary says the protocol does not constitute regulatory approval or authorization, medical or clinical advice, a final study protocol, or a guarantee of regulatory success.

**What the metadata says.** After Step 5, `waypoints/02_protocol_metadata.json` shows `protocol_version` "1.0 Draft" and `protocol_status` "complete", with `final_protocol_file` set to "protocol_complete.md". The fields `step_2_status` through `step_5_status` read "completed", `sections_completed` runs from 1 to 12, `sections_pending` is empty, and `regulatory_pathway` is IDE (devices) or IND (drugs). Its notes repeat that biostatistician review, clinical expert review, IRB approval and FDA feedback are still required.

**Where to find the later material.** Section 7 is Study Intervention, and Section 8 is Study Intervention Discontinuation and Participant Discontinuation/Withdrawal. Section 9, Study Assessments and Procedures, includes AE/SAE reporting. Section 10, Statistical Considerations, includes the sample size. Section 11 is Supporting Documentation and Operational Considerations, and Section 12 is References.

**Required before study initiation.** The summary lists eight items:

- A biostatistician reviews the draft and validates the sample size.
- A clinical expert reviews the study design and endpoints.
- The FDA gives input through a Pre-Submission meeting or IND/IDE feedback.
- An IRB reviews and approves the protocol.
- The sponsor completes all [TBD] items.
- Legal and regulatory review takes place.
- Site investigators review the protocol.
- The data safety monitoring plan is finalized.

**Recommendation from the skill.** Consulting regulatory affairs specialists, clinical trial experts and biostatisticians is strongly recommended before clinical study planning proceeds.